While asking Claude how to test a new billing module, Olu, a QA lead, wonders whether he was supposed to type some special command first to get expert help. With Anthropic's knowledge-work engineering plugin from `anthropics/knowledge-work-plugins` installed, he was not. Besides its slash commands, which the user invokes explicitly, the plugin includes skills: domain knowledge that Claude uses automatically when it is relevant. There are six of them, named `code-review`, `incident-response`, `system-design`, `tech-debt`, `testing-strategy` and `documentation`. Olu's question about coverage for the billing module is the kind of request `testing-strategy` is meant for, and a later question about paying down old shortcuts in the same code would fall to `tech-debt`.